Grace is writing the display logic for a streaming writing assistant. She assumed the finished version of a text block would show up after the signal that the block had ended, and her code handles the two in that order. The finished text keeps arriving earlier than she planned for.

With partial messages enabled in the Claude Agent SDK (`include_partial_messages` in Python, `includePartialMessages` in TypeScript), the sequence runs the other way. A content block's complete `AssistantMessage` comes after its `content_block_delta` events, the chunks of the block, but before its `content_block_stop` stream event:

```text
StreamEvent (content_block_start) - text block
StreamEvent (content_block_delta) - text chunks...
AssistantMessage - complete text block
StreamEvent (content_block_stop)
```

The same holds for a `tool_use` block. By the time Grace's code sees `content_block_stop` in this flow, the `AssistantMessage` for that block has already been delivered.